**Opened a second Managed Agents stream with `event_deltas[]` while the agent was mid-reply. No partial text for that reply. Why?**

You connected after the model request had started, and such a connection receives no deltas for that in-flight event. In Claude Managed Agents, live preview deltas (the `event_delta` events carrying incremental assistant text) go only to the connection that opted in through `event_deltas[]`, and only for as long as it stays open. The rule is the same for the session-level stream, `GET /v1/sessions/{id}/events/stream`, and for every thread stream, `GET /v1/sessions/{sid}/threads/{tid}/stream`. To preview a reply, have the opted-in stream open before you send the message. In the Python SDK:

```python
stream = client.beta.sessions.events.stream(
    session_id=session.id,
    event_deltas=["agent.message"],
)
```